`platform.claude.com/sessions` is the address of the Claude Console's Sessions page, where a session that uses an MCP tunnel gets created. MCP tunnels, a research preview on Claude Platform, give Claude access to private MCP servers. The flow opens with **Create session** and closes with a second click on **Create session**; an environment is selected before that closing click. Watch for a warning at this point: the Console can report that the chosen environment blocks MCP servers. The Use the tunnel in an agent guidance covers that case.